**Q: I'm building a bot for Zoom's chat product with Claude helping me. Is there anything ready-made that covers the usual things that break?**

Yes. Anthropic's knowledge-work-plugins repository on GitHub has a Zoom plugin in its partner-built folder. It is a Claude plugin for planning, building and debugging Zoom integrations. Its team-chat skill includes a troubleshooting guide titled "Common Issues and Solutions", which offers quick diagnostics and solutions for Zoom Team Chat development. The guide covers authentication errors, webhook problems, issues with the Bot JID (the chatbot's address, such as `v1abc123xyz@xmpp.zoom.us`), messages that fail to send or display, and buttons that don't work. The file is at `partner-built/zoom-plugin/skills/team-chat/troubleshooting/common-issues.md`.